Shell commands with large output once caused process memory, measured as RSS (resident set size), to grow without bound as the output grew in the Claude Agent SDK for TypeScript. The release that ended this unbounded growth was also the one that brought support for the Claude Sonnet 4.6 model. Both changes shipped in version 0.2.45.